**List Models on Google Cloud (Anthropic managed)**

Google Cloud (Anthropic managed) exposes List Models, from the beta Claude API reference, at `claude.googleapis.com`. The URL path holds the project, the location `global` and the workspace ID, followed by `/invoke/v1/models`. Authentication uses a bearer token printed by `gcloud auth application-default print-access-token`, and the `anthropic-version` header is set to `2026-10-21`.

```bash
curl https://claude.googleapis.com/v1/projects/$ANTHROPIC_GOOGLE_CLOUD_PROJECT/locations/global/workspaces/$ANTHROPIC_GOOGLE_CLOUD_WORKSPACE_ID/invoke/v1/models \
    -H 'anthropic-version: 2026-10-21' \
    -H "Authorization: Bearer $(gcloud auth application-default print-access-token)"
```